Looking back on a long stretch of exam preparation, a graduate student grows curious about what he actually played most, what he marked as liked, and which artists he is a fan of. The Melon plugin in the Claude marketplace says it helps users discover their listening habits. Six of its tools, the named functions it provides, carry the `mymusic_` prefix and concern the user's own music data:

```
mymusic_get_recent_content
mymusic_get_playlists
mymusic_get_most_listened_songs
mymusic_get_liked_list
mymusic_get_fan_artists_with_temperature
mymusic_get_my_fan_artist_temperature_history
```

The last two names refer to fan artists and "temperature," one of them to its history. Melon's listing also says its personalized recommendations are based on the songs a user loves and listens to most. He can add the plugin via "Add to Claude"; the service is currently available in Korean only.